# Pairing session: a first hour with Claude Managed Agents and no SDK

Priya had a terminal and an API key but no Anthropic SDK on her machine. Tomás sat down with her to begin.

**Priya:** Is plain cURL enough for Managed Agents?

**Tomás:** Yes. Raw HTTP suits anyone working without an SDK, or anyone who needs the requests themselves. Prepare the shell once, with the key exported and the shared headers in a bash array.

```bash
export ANTHROPIC_API_KEY="your-api-key"

HEADERS=(
  -H "Content-Type: application/json"
  -H "x-api-key: $ANTHROPIC_API_KEY"
  -H "anthropic-version: 2026-10-21"
  -H "anthropic-beta: managed-agents-2026-04-01"
)
```

**Priya:** Two of those contain dates. Which is which?

**Tomás:** `anthropic-version: 2026-10-21` names the API version, and `anthropic-beta: managed-agents-2026-04-01` names the Managed Agents beta. The other two carry your key and declare a JSON body. Each entry is a complete `-H` option, so a request picks up all four by expanding `"${HEADERS[@]}"`.

**Priya:** What can I create with that?

**Tomás:** Try a cloud environment. It gets a name and a `config`, and this one has limited networking with package managers and MCP servers allowed.

```bash
curl -X POST https://api.anthropic.com/v1/environments \
  "${HEADERS[@]}" \
  -d '{
    "name": "my-dev-env",
    "config": {
      "type": "cloud",
      "networking": { "type": "limited", "allow_package_managers": true, "allow_mcp_servers": true }
    }
  }'
```

**Priya:** Now I post to `/v1/sessions`?

**Tomás:** One step is missing. A session needs an agent that already exists, and you have only an environment so far. Call `POST /v1/agents` first, keep the `id` that comes back, and use it afterwards in `POST /v1/sessions`. That order never flips.